A student building his first Claude Code mod creates a placeholder test file, planning to fill it in later. He runs the tests and the run fails with `declares no test(): nothing ran`.

The message comes from `claude plugin test`, which requires every test file to contain at least one `test()`. Two other conventions apply. The file name must end in `.test.ts`, such as `first-mod.test.ts`, and the test kit, a test library, is imported from the `claude-code/testing` module:

```typescript
import { expect, test } from 'claude-code/testing'
```

Location is flexible, since a test file can be saved anywhere in the plugin directory. A path like `first-mod/tests/first-mod.test.ts` works. To clear the error, he adds a real `test()` call to the placeholder file and runs `claude plugin test` again.